**Q: Token is valid but missing a scope. How does the client find out which one my C# MCP server wants?**

You have to tell it, because the MCP C# SDK sends no `403` challenge in this case. A challenge is the `WWW-Authenticate` header that describes what the request lacked. The MCP authorization guide's ASP.NET Core example on .NET 10 adds it with an `OnForbidden` handler in `AddJwtBearer`:

```csharp
options.Events = new JwtBearerEvents
{
    OnForbidden = context =>
    {
        context.Response.Headers.WWWAuthenticate =
            $"Bearer error=\"insufficient_scope\", scope=\"mcp:tools\", resource_metadata=\"{resourceMetadataUrl}\"";
        return Task.CompletedTask;
    },
};
```

The header reports `insufficient_scope` and names `mcp:tools` as the scope needed. `resourceMetadataUrl` is the address of the server's Protected Resource Metadata document, `http://localhost:3000/.well-known/oauth-protected-resource/mcp` for a server at `http://localhost:3000/mcp`.